A city library's chatbot works on the developer's laptop and returns a 400 error in production. The production path adds a reverse proxy that forwards the request body intact but discards headers it doesn't recognize.

The chatbot calls Claude Haiku 5.5, a model with preserved thinking, and its requests include the `thinking.block_binding` setting so that it can choose `"drop_block"`. In the Claude API, that setting is paired with a beta value in a header:

```
anthropic-beta: thinking-binding-controls-2026-08-01
```

The proxy removed the header and let the setting through, and the Claude API answers that combination with a 400 error. The repair belongs in the proxy: forward the `anthropic-beta` header and `thinking.block_binding` exactly as the caller sent them, and never strip the first while passing along the second.